**`ExtraHeaders` (C#) and `option.WithHeader` (Go) need a companion setting**

`ExtraHeaders` and `option.WithHeader` set `X-Api-Key` by hand in the C# and Go Anthropic SDKs for Claude API version `2026-10-21`. Pair each with settings that stop environment credentials from going out too. The C# nulls cover `ANTHROPIC_API_KEY` and `ANTHROPIC_AUTH_TOKEN`, and the Go deletion covers `ANTHROPIC_API_KEY`.

```csharp
AnthropicClient client = new(
    new ClientOptions
    {
        ApiKey = null,
        AuthToken = null,
        ExtraHeaders = new Dictionary<string, string> { ["X-Api-Key"] = apiKey },
    }
);
```

```go
client := anthropic.NewClient(
	option.WithHeader("X-Api-Key", apiKey),
	option.WithHeaderDel("Authorization"),
)
```